Before changing a line of his Claude-powered restaurant-review moderator, a developer runs the untouched app over the whole eval. The cases he set aside for study average far lower than the ones he held back, by more than run-to-run variation would explain. He wonders whether to press on.

He should redraw first. Eval hill-climbing includes a check right after the baseline run: the mean of the train set (whose transcripts the analyzer reads to propose changes) and the mean of the test set (which it never opens) should agree within noise. When they don't, the split is drawn again before round 1, at random and stratified by `tags[0]`. The timing matters because, once settled, the split is fixed and stays unchanged for the remaining rounds.